# Review: a draft runbook for connecting Jira and Confluence to Claude Tag

A team on Atlassian Cloud drafted this runbook and asked for comments.

```text
1. Have each member enable their own claude.ai connector, or stand up an MCP server.
2. Generate an API token from the admin's own login.
3. Copy the token from Atlassian whenever it is needed again.
4. Add the connector in settings.
5. No maintenance required.
```

**Line 1.** Neither option describes this connector. Claude Tag's **Jira & Confluence** connector calls the Jira and Confluence HTTP APIs. It isn't an MCP server, and it isn't a member's personal claude.ai connector. Replace the line with a step the draft lacks: add plugins that cover Jira and Confluence on the **Skills and plugins** tab, so Claude knows how to call the API.

**Line 2.** Sign in as the Atlassian account dedicated to Claude, then create the token at id.atlassian.com/manage-profile/security/api-tokens.

**Line 3.** This won't work, since Atlassian reveals the token only once. Save it at creation time in a place where it can be retrieved.

**Line 4.** Spell out the path. Open **Organization settings > Claude Tag > Claude's connectors**, click **Add**, and select **Jira & Confluence**. Leave **Paste an API key** as the selected option and click **Continue to Jira & Confluence** to reach the connect form.

**Line 5.** Atlassian API tokens expire, and one year is the longest lifetime available. The runbook needs a step to create a new token and rotate the connector's credential before the old token lapses.